**Seeing every matter at once in the employment-legal plugin**

A lawyer with several clients needs to see which matters exist and which one is currently active. Anthropic's employment-legal plugin, in the claude-for-legal repository on GitHub, supplies that overview as a six-column table: Slug, Client, Matter type, Status, Opened and Active. Claude is told to build it by going through each `matters/*/matter.md` file and pulling the status from the front-matter or opening lines. The current matter gets a `*`, and anything in `_archived/*` goes under its own "Archived" heading. The command that produces this view is:

```
/employment-legal:matter-workspace list
```